**Picking the branch that a new `--environment` session checks out**

A Claude Code session started with `--environment` gets a checkout, and you can choose which named ref that checkout is based on. To run a smoke test against `main`, for example, name the branch with `--ref`:

```bash
claude -p "Run the smoke test" --environment ccpool_abc123 --ref main
```

Check the installed version first, because `--ref <branch>` needs Claude Code v2.1.224 or newer.